`truncated` is a boolean on a Claude Compliance API local session, false by default. It is true when the session has more inference calls than the service can return for one session, which is 100,000. In that case the messages endpoint returns only the session's earliest calls, up to that many, and ends before the session does. The session's `updated_at`, its last-call timestamp, is then a lower bound on the latest call and can differ between the list and retrieve endpoints.